**The skill fired, yet the plugin appears to lower the score**

A confusing result in a Claude Code plugin eval is a case where Claude did invoke the skill but scored worse with the plugin than without it. In the `claude plugin eval` output this appears as a passing `tool_used: Skill` grader next to a negative `Δ`. The first thing to question is the judge, since a small judge model may fail a correct answer that is laid out differently from the rubric's description. The remedy has two parts: rewrite the rubric so that formatting is not what settles PASS or FAIL, and repeat the run with `--judge-model sonnet`.